**Q: I maintain our dev setup and we install Claude Code through npm. What do the common npm errors map to?**

Four messages come up with npm installs of Claude Code:

- `Error: claude native binary not installed`: complete the npm install.
- `npm skipped the install script`: this is an npm 12 install issue, so apply the fix for npm 12 installs.
- `npm error code ENOTEMPTY` during an update or reinstall: remove the leftover package directory.
- `Native package "<name>" not found in full` during an npm install or update: free up space if the disk is full, then run the install again. Here `<name>` stands for the package named in your message.